An MCP tunnel works outward from your network. It is a path that lets Claude use a private Model Context Protocol (MCP) server, and the connections that form it start inside the network where that server runs. Because of that starting point, your firewall doesn't need inbound rules for it. Claude Enterprise has MCP tunnels available, while Claude Platform offers them in research preview.